Last week a ski-resort snow report service had a review request open for its connector. This morning the connector's status reads **Not approved**, and the developer can't say what happened. The goal had been to let skiers create an account while adding the connector in Claude.

One cause worth checking is whether anyone changed the OAuth app that the live server uses. With sign-up from your connector, the beta feature that offers **Continue with Claude** in a dialog box, an app change that starts a review cancels any open connector review request. The connectors in that request then return to **Test link only** or **Not approved**.

If the app did enter review after an edit, the fix is to wait until that review is over and then request the connector review again. Signing in with Claude is a Beta Service, and its behavior can change.